**Sora 2 Image-to-Video versus Seedance 2.0 R2V in QuickDesign**

The QuickDesign skill in anthropics/claude-plugins-community contrasts two video models: Sora 2 Image-to-Video (slug `sora2-i2v`, provider `kie`, category `video_generate`, status opt-in) and Seedance 2.0 R2V, where R2V means reference-to-video. The assessments below are the skill's own.

| Aspect | Sora 2 Image-to-Video | Seedance 2.0 R2V |
|---|---|---|
| Native audio | Cleaner mix | More aggressive music bed |
| Reference images | One `--image`, no `@Image1`/`@Image2` labels | Recommended for products |
| Voice across segments | New voice on every call | Locked with `--reference-audio` |
| Prompt description | Carries weight | Verbose text dilutes the reference |

**Images.** Without labels, the picture given to Sora 2 works as a hint and not as an anchor. A shirt color or a prop in the room is sometimes reinterpreted, which is why the skill rates Sora 2 as less reliable for product fidelity and sends product work to Seedance R2V.

**Voice.** On multi-segment UGC (user-generated-content style video built from several cuts), Sora 2's voice drifts from cut to cut. The skill warns against making it a default replacement for Seedance R2V there and says `--reference-audio` is currently the only way to hold voice character across segments.

**Prompting.** Because there is no `@Image1` to rely on, a Sora 2 prompt has to describe subject and setting. The skill asks for text that is descriptive but tight.

**Price.** Sora 2 is billed by duration lookup, not per second: 40 credits for 4 seconds, 65 for 8 and 95 for 12. The skill notes that this comes out cheaper per second than Seedance 2.0 R2V at 1080p.